**Upload File on Microsoft Foundry**

On Microsoft Foundry, the Claude API's beta Upload File method is called at the Foundry resource's own host, under the path `/anthropic/v1/files`. Authentication uses an `api-key` header holding `ANTHROPIC_FOUNDRY_API_KEY`, in place of an `Authorization: Bearer` header. The body is multipart form-data with the file in the `file` part.

```bash
curl https://$ANTHROPIC_FOUNDRY_RESOURCE.services.ai.azure.com/anthropic/v1/files \
    -H 'Content-Type: multipart/form-data' \
    -H 'anthropic-version: 2026-10-21' \
    -H "api-key: $ANTHROPIC_FOUNDRY_API_KEY" \
    -F 'file=@/path/to/file'
```